# Questions about the Create Plugin response

These answers concern the object returned by `POST /v1/organizations/plugins` in the Claude Plugins API, which only Claude Enterprise organizations without HIPAA readiness enabled can use.

**What identifies the Plugin?** The object has `type: "plugin"`, an `id`, a `name`, and the `marketplace_id` of the marketplace it lives in. `created_at` is an RFC 3339 timestamp.

**Do the descriptive fields refer to the newest version?** No. `latest_version_id` points to the newest version, while `description`, `display_name`, `components` and `content_scan` describe the served version, the one claude.ai serves to members.

**Why are `components` or `content_scan` null?** `components` is null when the contents were not enumerated, and `content_scan` is null when the version has not been scanned.

**Can the name change later?** An organization-owned Plugin keeps its `name` for its whole lifetime. A member-owned Plugin's `name` changes if its owner renames it in claude.ai, though its `id` does not.

**How do `owner` and `created_by` differ?** `owner` says where the Plugin lives: `type: "organization"` for an organization-owned marketplace, or `type: "user"` with a `user_id` for one member's personal marketplace. `created_by` records who made it. That is a user actor, an `api_actor`, or null when no creator is recorded. An `api_actor` is an Admin API key, given in the form the Compliance API activity feed uses:

```json
{ "type": "api_actor", "api_key_id": "..." }
```